A solo developer making a Flutter app for remote music lessons has planned to get video working first and to add code that reacts to things happening in the session near the end of the project. He asks whether that order suits the Zoom Video SDK.

According to the zoom-video-sdk-flutter skill in the Zoom plugin of anthropics/knowledge-work-plugins, the wiring should come sooner. The skill states: "Integration is strongly event-driven; bind listener flows early." A listener is the code that responds to events from the SDK, and it should be bound early instead of left for last. The skill characterizes the SDK as having a helper-based API surface and an event model, covered in `concepts/sdk-architecture-pattern.md`. Its Event Handling Pattern, `examples/event-handling-pattern.md`, deals with listener mapping and action routing.